Modifying tool results is an advanced use of the tool runner, the beta helper in the Claude API SDKs that runs tools for Claude and sends back their output. It means editing a result after the tool has run but before Claude gets it. One use is transforming the output. The other is attaching metadata, for example `cache_control` set to `{"type": "ephemeral"}`, which enables prompt caching on that tool result. Support varies by SDK: in C# these edits are not currently supported, and in Go the outer `tool_result` block cannot be changed through the runner.